Traffic from a self-hosted environment might not follow the host rules that an organization sets for Claude in Claude Tag. An environment is the sandbox that Claude works in, and the rules are domain entries, which a Bundle holds to allow or block requests to named hosts. Those entries, created through the beta Claude Tag API (Claude Enterprise organizations only), depend on a single component that a self-hosted sandbox might go around. That component is Agent Proxy, the network layer of Claude Tag.